A workspace for a climbing-gym chain is ready at a membership-retention email tool, yet the developer can't pick the chain's bucket for it. The chain confirmed that morning that it ran the setup.

The customer's confirmation isn't the last step. In the Claude Console, a customer-held Enterprise Frontier Safeguards (EFS) bucket can't be selected for a workspace until **Test setup** passes, and the platform runs that test after the customer confirms.

If the **Connect storage** dialog box is still open, the developer clicks **Test setup** there. If it was closed, the developer clicks **Finish setup** beside the bucket first. For a Google Cloud Storage bucket, 10 minutes should pass after the confirmation so that the grants take effect. Once the test passes, the bucket can be selected for the workspace.